**Q: Port 8443 behind a redirect, with ngrok for staging. Will that work as the endpoint for Claude Enterprise Inference hooks?**

No, all three parts break the requirements. The endpoint of your AI security server, the service that receives verdict requests and answers allow or deny, has to be an `https://` URL on port 443, so 8443 is out. It must be reachable without redirects, and its host must be publicly routable. As for ngrok, Anthropic's network policy blocks reverse-tunnel hosts, so ngrok and similar tunnel services are unsupported, and that includes testing. Put the server, staging copy included, on a domain that you control and point Inference hooks directly at it.